When three people each ask Claude something in the same Slack thread, the thread's cost isn't pinned on one of them. It is divided reply by reply, with the spend for each answer going to whoever wrote the message being answered, and no piece of spend is ever assigned to more than one user. This is the rule for requested work in Claude Tag's per-user attribution, which Claude Enterprise organizations read from the beta Analytics API cost endpoint under `claude_tag_user_id`.